Email and calendar connectors and messaging connectors are among those most people set up first in Claude Cowork, where connectors give Claude access to the apps used for work. Email and calendar means Outlook via M365 (Microsoft 365) or Gmail, and serves for pulling context out of meetings, drafting follow-ups and finding past threads. Messaging means Slack, or Teams via M365, and serves for searching channel history and synthesizing what the team has said.